**Sharing the /counsel-spend-review skill**

`/counsel-spend-review` is a custom skill that a user builds from an outside counsel review in Claude Cowork. It carries three things: the team's billing guidelines, its variance thresholds and its talking-point format. Shared with teammates, it lets legal ops and the in-house owners run every firm the same way, so the partner conversation starts from the same prep.